`/v1/compliance/apps/chats/{claude_chat_id}/messages` is the Claude Compliance API path used to find the message that produced a generated file, a file the assistant created via tool use. The lookup applies when the file's metadata has `claude_chat_id` set, since that field can be null. After fetching the chat's messages, match the file on `generated_files[].id`.

```
/v1/compliance/apps/chats/{claude_chat_id}/messages
```